**`effort` option**

`effort` is a `query()` option in the TypeScript Agent SDK that controls how much effort Claude puts into its response. It accepts five values: `'low'`, `'medium'`, `'high'`, `'xhigh'` and `'max'`. The default is `undefined`. The option works together with adaptive thinking to guide how deeply Claude thinks.

```typescript
import { query } from "@anthropic-ai/claude-agent-sdk";

for await (const message of query({
  prompt: "Hello",
  options: { effort: 'high' },
})) {
  console.log(message);
}
```